**Q: New admin here. Finance asked how much each person spent on Claude Code. Where do those numbers actually live?**

It depends on how your organization connects Claude Code to Claude. On Teams and Enterprise plans, per-user usage and spend numbers come from the spend report, which you find in your organization's analytics settings. When Claude Code runs through a cloud provider, the provider exposes spend in its own billing tool: AWS Cost Explorer for Amazon Bedrock, GCP Billing for Google Cloud's Agent Platform, or Azure Cost Management for Microsoft Foundry. If finance is also planning an enterprise budget across Claude chat, Claude Code, and Cowork, the Claude Enterprise consumption guide covers that planning.